**The `running` status after a turn stops (Managed Agents, async tools)**

`running` on a thread of a Claude Managed Agents session (beta) with async tools doesn't mean that the turn is still going normally. After most stops, such as a refusal or a `billing_error`, the scripts that the agent started remain open and carry on without a time limit. The thread keeps the `running` status for as long as they work, and runtime accrues during that period. Interrupting the agent ends them. The budget is handled differently, since the server ends some scripts there on its own.